**Servers that don't list skills to older clients**

Some Model Context Protocol (MCP) servers list no skills for Claude Code versions earlier than v2.1.332. Someone running v2.1.331 can recognize the case by opening the connected server's page in `/mcp`: the **Protocol** row is present, yet nothing labeled **View skills** is offered. Moving to Claude Code v2.1.332 or any later release is the step that addresses it.